A mobile studio wants an automated helper that works through bug reports in an isolated cloud workspace. Its developer has been designing three home-made pieces: a stored configuration for the helper, a template for the workspace, and a record of each ongoing run.

Claude Managed Agents already has this shape. Its API reference covers three groups of endpoints, all in beta:

- **Agents** define reusable, versioned agent configurations (`POST /v1/agents`, `GET /v1/agents`).
- **Sessions** run stateful agent sessions in managed cloud sandboxes (`POST /v1/sessions`, `GET /v1/sessions/{id}/events/stream`).
- **Environments** configure sandbox templates for agent sessions (`POST /v1/environments`, `GET /v1/environments`).

Each home-made piece maps to one group. The reference is at `https://platform.claude.com/docs/en/managed-agents/sessions`, and Beta headers explains how to access beta features.